**Gains and losses from the narrow-search instruction**

The narrow-search instruction for Claude Opus 5.6 is this system prompt text, intended for non-coding work:

```text
Keep each tool output small. Use narrow search terms and print only the few lines or the one section you need. Widen only if the first look misses. The reader sees only your final answer, not your research, so anything you found and left out is lost to them.
```

On the benefit side, Anthropic's testing recorded less needless research and costs 10–33 percent lower on document and research tasks. On the other side, scores on web research and workflow evaluations dropped slightly. An application adopting it should check quality on its own tasks.